**Intake form for a suspected intruder: Claude Enterprise MCP tunnels**

Each field on this form determines part of the compromise response, the procedure that shuts down and replaces an MCP tunnel.

**Field 1: Where is the intruder suspected?**
- *A cluster or host that runs the tunnel stack:* list every tunnel with an install there and respond for each one.
- *An Owner's account or session:* this also triggers the response.

**Field 2: Does the organization have access to MCP tunnels?**
- *No:* the tunnel's page presents a **Tunnel token** where a banner or **Beta token** would otherwise be. Record "rotate only" or "value can be shown." The first answer selects the **Beta token** steps, and the second selects the steps for "This is a beta tunnel."

**Field 3: Is the Connect tokens section missing, or is there a Beta badge or Beta token?**
- *Yes:* the response for a research preview tunnel comes first, except when those steps already led here.

**Field 4: After the tunnel is archived, must each tunnel be checked before work continues?**
- *Yes, if* an Owner's account could be compromised as well. The account is secured before the check.
- *Yes, if* a cluster or host could be exposed and the page showed a **Beta token** or "Use connect tokens for this tunnel."

**Field 5: In that second case, is a tunnel to be checked on a release before 3.0.0?**
- *Yes:* request the check from the Anthropic account team, and do not revoke any certificate until then.